**We found one `access.public_client` event in our Claude apps gateway audit trail. Was that request blocked, and does one event mean it happened only once?**

Neither. While `access_control.allow_cidrs` is empty, the gateway watches for clients outside the private ranges (`10.0.0.0/8`, `172.16.0.0/12`, `192.168.0.0/16`, `100.64.0.0/10`, `127.0.0.0/8`, `::1/128`, `fc00::/7`) but answers them exactly as it otherwise would.

When it serves such a request, it logs a warning and emits the `access.public_client` audit event with the client IP. It does so once per process, so a single event says nothing about how many public requests followed.

Two kinds of traffic never trigger it. Link-local addresses, `169.254.0.0/16` and `fe80::/10`, aren't counted as public, and health probes to `/healthz` and `/readyz` are answered before the check runs.